**Which party issues tokens, and which one accepts them, in MCP**

Issuing an access token and accepting one are two different jobs in the example discovery flow of the Model Context Protocol (MCP) specification 2026-07-28. Tokens come from the authorization server. Requests carrying those tokens go to the MCP server, which OAuth terminology calls the resource server. The party that moves between them, first collecting a token from one and then presenting it to the other, is the MCP client. That makes three roles in all: client, resource server and authorization server.